**First multiagent build here. The roster is set up, so where do I tell the lead how to use its team?**

In the coordinator's `system` prompt. Claude Managed Agents (beta) gives the coordinator delegation tools automatically, and it decides when to use them, so the prompt carries your policy. Cover four points: what to hand off and to which agent, how many to run at once, what to keep for itself, and what is too small to delegate.

```python
system="Make the change yourself. Then send the changed paths to three Concurrency reviewers in parallel and the test command to Test writer. Keep design decisions and the final summary. Do single-step edits yourself."
```

Add that each task must carry paths, constraints and report format, because subagents cannot see the coordinator's conversation.